### Claude Code won't guess whether cloud sessions are allowed

Until it knows your organization's policy, Claude Code refuses to send a message to a cloud session through `claude --cloud <session-id>`. Two different errors tell you what happened:

- Loading the policy failed: the error opens with `Cloud sessions aren't available:` and then names the cause, which you should address.
- Loading is still unfinished: verify your network connection and run the command again. The error here is `Couldn't verify your organization's policy for cloud sessions. Check your network connection and try again.`